`httpx2.alias_httpx()` makes `import httpx` resolve to `httpx2`, and `import httpcore` resolve to `httpcore2`, for the whole process. It is called once at start-up in applications that use v1 of the Anthropic Python SDK, which is built on `httpx2`. It suits those who would rather not edit imports, or whose other code still imports `httpx` and has to share clients, transports or exception types with the SDK. The call must run before anything imports `httpx`, or it raises a `RuntimeError`. It is meant for applications; a library should never call it on behalf of its users.

```python
import httpx2

httpx2.alias_httpx()
```